**How to handle a counterparty's contract with Claude for Word**

Claude for Word, the Claude add-in for Microsoft Word, can summarize the tracked changes a counterparty returns. A counterparty file is also an external document, which brings prompt injection risk: malicious instructions hidden in document content to trick Claude into unintended actions.

1. **Decide whether you trust the file.** Use the add-in only with trusted documents. Counterparty files, downloaded templates, and files shared by email can hide instructions that push it to extract data, modify records, or act destructively. These instructions can sit in text, comments, tracked changes, headers, and footers.

2. **Know what an attack could do.** Testing has found scenarios where Claude for Word was manipulated into sharing sensitive information, either through web searches containing that data or through file system access exposing proprietary information. Other scenarios changed critical content such as contract terms or financial figures, or carried out destructive actions without verification when Claude was allowed to act unsupervised.

3. **Make your request.** For example: "Summarize what the other side changed and flag anything that's worth discussing." For edits, enter tracked changes mode so each one lands as a revision in Word's review pane.

4. **Read each confirmation.** When Claude proposes a risky operation, you are asked to confirm before it runs. Check these prompts closely, above all when the content came from outside.

5. **Review before sending.** Claude for Word is not recommended for counterparty sends or final client deliverables without human review, or as a replacement for legal or financial judgment. It is also not recommended for litigation filings or audit-critical documents without verification, or for highly sensitive or privileged documents without proper controls.